**Timeline: How Claude Code Spread Through Money Forward**

This sequence follows Anthropic's case study of Money Forward, the Japanese cloud-based financial software company.

**Launch of MEPAR.** Money Forward set up Money Forward Engineering Productivity AI Research (MEPAR) so that every engineer would get a productivity boost. Its evaluation process relied on small trial groups, and a tool was rolled out only if it received strong feedback.

**The trial.** As with every MEPAR trial, Claude Code got a public channel in which members traded thoughts and described their usage. Any employee in the company could follow along.

**Requests from outside.** Once trial members shared their results, more than 200 engineers from teams that were not part of the trial asked for access. Adoption became bottom-up instead of top-down, since engineers pulled Claude Code into their workflows after seeing their peers gain productivity.

**July.** Money Forward rolled out Claude Code across the whole organization.

**August.** The company hosted a training workshop with Anthropic. After the rollout and the workshop, the case study says, Claude Code became essential infrastructure. The channel created for the trial became the official Claude Code channel and the most active AI-related channel at Money Forward.

**At the time of the case study.** Money Forward reported that more than 80% of its engineers had adopted Claude Code and that over 70% used it daily. The code acceptance rate exceeded 90%. An internal survey of early adopters put the average time saved at 7 hours per week per engineer.